**Q: I'm new to hookify and curious how its configure command knows what rules I have. Is there a central registry it looks up?**

The rule files themselves are what it reads. The configure command of the hookify plugin (anthropics/claude-plugins-official) tells Claude to search for them with the Glob tool, which matches file names against a pattern:

```
pattern: ".claude/hookify.*.local.md"
```

A rule saved as `.claude/hookify.warn-rm.local.md`, for example, matches that pattern. For every file found, Claude reads it and pulls two fields out of its frontmatter, the YAML block at the top of the file: `name` and `enabled`. From those values it builds a list of rules together with their current state, and that list is what you then choose from.